**Worked Example: From Question to Campaign Change With the Supermetrics Claude Connector**

Supermetrics, a European startup whose marketing data infrastructure serves more than 200,000 businesses, offers a connector that links Claude to a marketer's ad and analytics platforms. This illustration follows one marketer through the flow that Anthropic's case study describes.

1. **The question.** The marketer asks Claude why a Meta campaign underperformed.
2. **The tool calls.** Claude calls the relevant Supermetrics tools, and the answer is pulled live from the connected platforms.
3. **The data.** The Supermetrics server returns normalized data, drawn from hundreds of marketing sources. It arrives with a source, a timestamp and the transformation logic.
4. **The recommendation.** Claude reasons over what came back and recommends what to do next.
5. **The change.** With approval, Claude can pause or adjust the campaign in the same conversation.
6. **A new campaign.** If the marketer asks Claude to create a campaign, it is created in a paused state. Nothing goes to market until a person actively chooses to launch it.

Steps 5 and 6 depend on write actions, which change campaigns instead of only reading their data. Supermetrics built these for creating and editing campaigns on Google Ads, Meta, Microsoft Advertising, TikTok, LinkedIn and Snapchat, and human approval is required before anything goes live.

The guardrails around write actions were designed up front rather than patched in after testing. Customers can set approval levels per account, and an approval page lays out each change so that stakeholders can approve or reject it. Co-CEO Mikael Thuneberg stated the principle behind the design: "The system should never take an action that could surprise the user."